At a wine shop, the online sommelier chat streams its answers from tasting notes, but the source links only appear once the whole reply has finished. The developer assumed references come in a single bundle at the end.

With the Claude API citations feature, which returns the document passages behind each claim, a streamed response delivers them along the way. Every citation gets a `content_block_delta` event of its own, and that event's `delta.type` is `citations_delta`. One delta holds exactly one citation. The client's job is to add it to the `citations` list of the `text` content block that is streaming at that moment.

In Python, with each event parsed into a dict:

```python
delta = event["delta"]
if delta["type"] == "citations_delta":
    current_block.setdefault("citations", []).append(delta["citation"])
```

A claim backed by two passages therefore produces two such events, so the shop appends each one and never overwrites the list.